A newspaper group keeps its editorial plugins together in one marketplace in its Claude Enterprise organization. The newsroom's systems developer has been setting who can use each plugin one at a time and wants a default that covers the whole collection.

The Plugins API's plugin marketplaces resource provides that in three requests. `GET /v1/organizations/plugin_marketplaces` finds the marketplace's ID. `GET /v1/organizations/plugin_marketplaces/{marketplace_id}` looks up that marketplace so he can confirm it is the right one. `POST /v1/organizations/plugin_marketplaces/{marketplace_id}` sets the default installation setting for its plugins, an installation setting being the control over who can use an organization-owned plugin.

All three requests use an Enterprise Admin API key. The two lookups accept the `read:plugins` scope, and the update accepts `write:plugins`.